**Conditions that switch off plugin analytics in Claude Code**

Setting `DISABLE_TELEMETRY`, `CLAUDE_CODE_DISABLE_NONESSENTIAL_TRAFFIC` or `DO_NOT_TRACK` stops plugin analytics in Claude Code from being sent. The same holds during a test run, on a deployment that has its own OAuth URL, on a cloud gateway (whether signalled by the environment's switch or by the managed policy's login pins), and on a third-party provider such as Bedrock, Vertex or Foundry when the host does not manage it. These are the conditions under which the CLI's own analytics are off, and the built-in `telemetry` mod follows them all.